**Why the app has to stay open while Claude works on local files**

When a Claude task runs in the cloud but needs to read or change files on your computer, those reads and writes pass through an app on your machine. That app is Claude Desktop, which is why you begin the task there and keep it open. Folders you haven't connected remain out of Claude's reach, and the permissions you chose determine what it can do in the folders you did connect.